Binti's Claude-powered tools for child welfare agencies are adopted quickly, according to co-founder and CEO Felicia Curcuru, because leadership teams are focused on reducing burnout and retaining skilled social workers. She also said in Anthropic's customer case study that families are often very open to AI helping with paperwork, since they want social workers' full attention and fewer delays. Supervisors noted that "AI-assisted reports are consistently more thorough and accurate than what we typically see."